# FAQ: when the Compliance API cannot find an organization, role, or group

**A role ID that worked last month now returns `Role not found.` What changed?**
The Compliance API's organization, role, and group endpoints answer with a 404 of type `not_found_error` when the ID in the path (`org_uuid`, `role_id`, or `group_id`) doesn't exist or has left the tree that your key can read. Roles and groups can be deleted, and an organization can be unlinked from its parent tree.

**Does the message say which ID failed?**
Only for organizations, where the message quotes the `org_uuid`. Role and group messages are generic: `Role not found.` and `Group not found.`

**How do I learn what happened to the record?**
Look for the ID on the matching list endpoint. Then compare it with recent organization, role, or group activities in the Activity Feed.

**Why does the settings endpoint word its 404 differently?**
`GET /v1/compliance/organizations/{organization_id}/settings` has its own message:

```text
organization `91012d09-e48b-438e-a489-1bebfd8fa6f9` not found in this organization's hierarchy
```

Three conditions produce it: your key doesn't cover that organization, the `organization_id` isn't a valid UUID, or the settings endpoint isn't enabled for your parent organization.

**Can I tell those three apart from the body?**
No. The body is the same on purpose, so that a 404 doesn't disclose whether an organization exists.

**The ID appears in List organizations, and settings still returns 404. Now what?**
A known-good ID that keeps failing means the settings endpoint is not enabled for your parent organization. Contact your Anthropic representative.